**Can we let only some teams make documents and presentations in Claude? Will everyone else be locked out of reading them?**

You can limit who creates them, and the others keep the ability to open what they're sent. On Claude Enterprise plans, custom roles, which apply to members whose role is set to "Custom," include two capabilities for this. Docs lets a member create docs with Claude Docs, and Slides lets a member create slide decks with Claude Slides.

They are separate toggles, so a role can grant one and leave out the other. A member lacking Docs can still open docs shared with them, and a member lacking Slides can still open shared decks.